Once claude-sonnet-5-6 or another supported model has looked at a file through the Claude API's text editor tool, it may decide that the file should change. Sometimes existing text must give way to different text, so the tool use request states both the old version and its replacement. Sometimes new text belongs at a particular line number, as with an added comment. The first kind of edit is the `str_replace` command, and the second is the `insert` command.